An AI system has constraints, and working within them depends on examining its outputs thoughtfully and critically. The evaluation covers both what the AI produces and how it behaves. In the AI Fluency Framework, which the Claude Academy course "AI Fluency: Framework and Foundations" teaches, this evaluative skill is named Discernment. It is one of the 4Ds, the framework's four core competencies.